**Naming a business step around my Claude call in a .NET trace**

*I'd like the trace to show a step called something like "summarize_issues", with the Claude session call underneath it. Which class starts a span like that?*

Use `ActivitySource` from `System.Diagnostics`. Its `StartActivity` method opens your span, and a `using` block keeps it open while the Anthropic C# SDK call runs:

```csharp
using System.Diagnostics;

var source = new ActivitySource("MyService");

using (source.StartActivity("summarize_issues"))
{
    await client.Beta.Sessions.Events.Send(session.ID, parameters);
}
```

Here `parameters` holds a `user.message` event, which is sent to the session through the SDK's `Beta` sessions API. `summarize_issues` becomes the parent: it contains the SDK span, and the SDK span contains the Claude API span. Add `"MyService"` to your OpenTelemetry tracer provider with `AddSource`, next to `com.anthropic.sdk.csharp*`.